`deny_message` is an optional field on the `inference_hooks_config_updated` activity, which the Claude Compliance API returns from `GET /v1/compliance/activities`. It holds the text an administrator wrote for users to see at the end of the error message when the organization's Inference hooks policy blocks a request, as configured after the change. The field takes three forms. A non-empty string is the administrator's own wording. Null means the built-in default message is in effect. An empty string means the administrator configured an empty message, and in that case no text is appended to the error.